The Readwise plugin for Claude exposes 22 tools, split into two groups by name prefix. Six names begin with `readwise_` and deal with Readwise highlights and the daily review; `readwise_search_highlights` and `readwise_get_daily_review` are two of them. Sixteen begin with `reader_` and cover Reader documents, tags, highlights and exports, as in `reader_create_document`, `reader_list_tags`, `reader_create_highlight` and `reader_export_documents`.